`modernize-review`, a command of the code-modernization plugin for Claude Code, asks its questions about business rules in a pop-up and never edits `BUSINESS_RULES.md`, the file that holds the mined rules. The person's answers go into two other files in the system's analysis folder, where `$system` is the name of the system:

```
analysis/$system/RULE_REVIEWS.json
analysis/$system/RULE_REVIEWS.md
```

The JSON file receives the merged answers, and the Markdown file is written from it.